An engineering director with little budget left must choose which agent safeguard to tackle this quarter. Her developers review every line of application code, yet the files that set agent permissions and instructions get edited casually.

Anthropic's guide "Zero Trust for AI agents" calls configuration integrity, the detection and prevention of unauthorized configuration changes, one of the more straightforward controls to implement. Most organizations already have the building blocks. Version control, code review and CI/CD pipelines (the automated systems for continuous integration and delivery) apply to agent configurations the same way they apply to application code.

The key, the guide says, is treating agent configurations with the same rigor, since a modified configuration can be just as damaging as a code vulnerability but is often easier to exploit. Her team can send those files through the repository, reviews and pipelines it already uses.